Olu, the CTO of a fitness app company, is writing a short summary for his fellow executives about letting Anthropic use the team's Claude Code sessions. Two blanks remain in his draft: how long Anthropic keeps what is shared, and whether the training data is tied to the rest of the company's customer information.

Anthropic's Development Partner Program, the voluntary program through which eligible organizations share Claude Code sessions to improve Anthropic's services and models, answers both. Shared data is stored securely for up to two years. Data used for model training is not associated with other customer information. Olu should also record that the retention period survives a departure: the company can leave whenever it wants, but data it provided earlier is still stored for up to two years.